**Design note: the reviewer is the limit in Claude Tag**

*Problem.* In Claude Tag, Claude works in Slack and handles each task in a separate thread. Start ten tasks and Claude runs ten threads. The person reviewing them has no such parallelism: every thread that calls for your judgment routes through you serially. Threads started faster than they are reviewed pile up in a queue.

*Principle.* Match the number of threads to your review rate. Three conventions support this: one channel per project, batched reviews, and marking closed threads. This note explains the reasoning behind the last two.

*Why batching is cheaper.* Returning to your threads carries a cost each time, because every return is a context reload. Suppose six threads are waiting. Checking them at six separate moments through the day means six returns, while sitting down once for all six means one. The number of threads is the same in both cases, and the single sitting costs less.

*Why closed threads need a visible mark.* A thread closes when someone can confirm that the work is done. React with ✅ to anything you consider done, so that the decision is visible in Slack. The mark has a second use if you run a digest routine, which is standing work that Claude posts in the channel where you set it up. Tell that routine to skip threads carrying ✅, and the digest leaves out the work that you have already accepted.

*Combined practice.* Work through the waiting threads in one sitting, reply where Claude needs direction, and add ✅ to each finished thread before you leave.